**Upgrading an Opus conversation keeps its reasoning; downgrading doesn't**

A developer who changes the model ID to a newer Opus version mid-conversation keeps Claude's earlier reasoning in play. The moves from Claude Opus 5 to Opus 5.5, from Opus 5 to Opus 5.6, and from Opus 5.5 to Opus 5.6 all leave the older model's thinking blocks readable. Each reverse move loses the newer model's reasoning for that request: 5.6 to 5.5, 5.6 to 5, and 5.5 to 5. These outcomes belong to the model-switch rules of preserved thinking, which decide which returned thinking blocks a model can use.